The .skill file that `package_skill.py` produces is a zip file with a .skill extension. The script is part of the skill-creator skill in Anthropic's anthropics/financial-services GitHub repository, where it turns a completed Claude skill folder into a distributable package once validation has passed:

```bash
scripts/package_skill.py <path/to/skill-folder>
```

The resulting archive is named after the skill, as in `my-skill.skill`, and is what gets shared with the user.